Marcus handles bug reports for a small open-source team and sometimes patches the libraries it uses. One user passed an empty placeholder to a parameter of Anthropic's Python SDK that isn't supposed to accept one. Marcus drafts a fix that silently treats it as if nothing had been passed.

The `CLAUDE.md` guide in anthropics/anthropic-sdk-python calls this "Working around a missing type checker." Contributors are told to assume that callers use a type checker, so runtime validation should not be scattered around. Code should also not quietly coerce a value that the types already forbid. The guide's own example matches his patch: reading an explicit `None` as "unset" for a parameter whose type doesn't allow `None`. The instruction is to drop the workaround.

One exception applies. Where a wrong value would be a security problem, the code validates explicitly and rejects anything unknown.